**I'm new to all this. Our legal work runs through Carta Law, and someone told me Claude can answer questions about it. Where would those answers come from?**

They come from two places, according to Carta's listing on the Claude marketplace. Carta Law clients who use the Carta integration for Claude can ask about their legal work and get answers from live matter data. They can also get information that has been extracted from executed documents. So a question about your ongoing legal work can draw on the live data for that matter, while a question about an executed document can draw on the details extracted from it. The listing describes this capability for Carta Law clients specifically.